**`max_jwt_lifetime_seconds`: picking between `7500` and `86400`**

`max_jwt_lifetime_seconds` sets the longest Microsoft Entra token lifetime that a tenant's Anthropic federation issuer accepts, and the right value follows from the workloads that call the Claude API.

- `7500`: pods on Azure Kubernetes Service (AKS) using Entra Workload Identity with default token lifetimes.
- `86400`: a tenant that also runs managed identity workloads. This value covers both paths.

The larger number widens the period in which a leaked Entra token can still be exchanged for an Anthropic access token.